Long paragraphs ending in several open questions slow down the developer of an astronomy club's stargazing planner, who would rather pick from a short list. The planner uses the Claude API and is being improved against its eval, a fixed set of scored test cases.

In the `/claude-api hillclimb` workflow, decisions such as what is in scope to change, which change to try next and whether to spend another round go through the `AskUserQuestion` tool instead of free-text prose. One call batches up to four related questions. Each question carries two to four concrete options, and the recommended option is listed first and labelled "(Recommended)". A question about continuing might offer "Run one more round (Recommended)" followed by "Stop here". Where the tool is unavailable, as in headless runs, the workflow asks one short question at a time.